A bank that an equity analyst has followed for years reported its quarter this morning, and her editor wants the full written update quickly. A few bullet points will not do, because the firm expects a formal report of several pages.

The earnings-analysis skill in the Earnings Reviewer plugin, listed in the Claude marketplace, is made for this kind of document. The listing says it creates professional equity research earnings update reports that run 8-12 pages and 3,000-5,000 words, in a fast-turnaround format. The reports analyze quarterly results for companies already under coverage, meaning companies the analyst already follows. Her bank meets that condition, so earnings-analysis matches the assignment, and she can tell her editor what length to expect before the draft exists.